**Getting a GitHub repo into a session's container**

To have a repository cloned into the container at session start, Claude Managed Agents (beta `managed-agents-2026-04-01`) needs its address as a plain HTTPS URL made of owner and repository name. Leave off any `.git` ending, and don't supply an SSH address.

```python
"url": "https://github.com/anthropics/claude-cookbooks"
```

The pattern is `https://github.com/{owner}/{repo}`. Use an Anthropic-hosted `anthropic_cloud` environment, since a self-hosted sandbox won't clone from GitHub. The address goes in the `url` field of an entry in the session's `resources` list whose type is `github_repository`.